**Changing `action` on a Claude Tag domain entry**

`action` decides whether a domain entry in a Claude Tag Bundle lets matching requests through (`{"type": "allow"}`) or refuses them (`{"type": "block"}`). It can be switched in either direction with an update, but not alone. The same request must also carry three fields inside `match`: `ports`, `methods`, and `path_patterns`. If they are missing, the Claude Tag API responds with `400` and gives no error code. The usual rule that omitted fields keep their values doesn't remove this requirement. The API is a beta that only Claude Enterprise organizations can use.